Not every chat, task, or scheduled task would change models automatically, Anthropic cautioned in a changelog entry dated November 24, 2026. For that reason it asked users on Free, Pro, Max, and Ultra plans to go through each one and select Claude Sonnet 5.5 before December 8, 2026. That deadline was the day the model those items were using, Claude Sonnet 4.6, would leave the model selector.